The bill for a résumé-feedback service's test run rose right after its developer tried a new combination of Claude model and effort level. She is ready to cross that combination off as too costly.

The jump may not come from the model's behavior. Changing a lever such as model or effort can silently invalidate a previously healthy prompt cache, the stored prefix that repeat requests reuse, and the result is a cost regression that looks like model behavior. Two facts explain the risk: the cache is per-model, and on the Messages API the top-level effort shapes the rendered prompt.

Before trusting the figure, she verifies that breakpoints are set, that the cached prefix holds no dynamic content, and that `cache_read_input_tokens` is nonzero. The same verification follows every step of the model × effort walk (trying combinations one step at a time), not only the initial setup.